When edits to earlier turns are causing 400 prefix check errors on Claude Fable 5.2 and the fix isn't ready, requests can be kept running by discarding the invalid thinking blocks. The model then proceeds without that reasoning, and output tokens can go up, so this is no long-term setting. It requires the `thinking-binding-controls-2026-08-01` beta header and the value `"drop_block"`. Where any mismatch signals a bug, production code should stay on the default, `"error"`. Both are values of `prefix_mismatch_behavior`.